**How little a slash command requires**

One line of prompt text is enough for a working Claude Code slash command; for example, a file holding only "Review this code for common issues and suggest improvements." has no YAML metadata at all. An author who wants a little more can place a single `description` field above that prompt, fenced by `---` lines:

```yaml
---
description: Review code for issues
---
```

The frontmatter reference in the plugin-dev plugin labels the bare prompt the Minimal Command and the version with a description the Simple Command.